Fees trouble a freelance developer on both of her contracts, one for a broadband provider and one for a comedy club. Shoppers must see the charges, and staff price edits must leave them intact.

Claude for commerce, an open-source blueprint to fork and adapt, has a runnable example near each job, both over fictional data.

The telecom example's storefront has account context, a plan matrix, and server-authored fee disclosures. Its merchant portal shows plan mix, price moves that state the lines affected, and protected regulated fees.

The entertainment example's storefront has timed holds, waitlists, transfers, a venue map, and all-in fee disclosures. Its merchant portal covers event pacing, hold releases that add real capacity, and fee-preserving price moves.

She can run both from github.com/anthropics/commerce-agents, then adapt telecom for the broadband provider and entertainment for the club.